The `encrypted_content` string on a `web_search_result` lets Claude see earlier search results again in later turns. On a follow-up Messages API request, the API decrypts it and restores those results in Claude's context. For this to work, the assistant's content blocks from the earlier response go back exactly as received, with every result's string intact. Leaving the field out or altering it makes the request fail with a 400 validation error.

```json
{
  "type": "web_search_result",
  "url": "https://en.wikipedia.org/wiki/Claude_Shannon",
  "title": "Claude Shannon - Wikipedia",
  "encrypted_content": "EqgfCioIARgBIiQ3YTAwMjY1Mi1mZjM5LTQ1NGUtODgxNC1kNjNjNTk1ZWI3Y...",
  "page_age": "April 30, 2025"
}
```